**Q: Can I treat the folder where clinical-note-extract saves its results as our long-term archive?**

No. The clinical-note-extract skill in anthropics/healthcare offers to write the records and report to `~/.claude/data/healthcare/clinical-note-extract/<run-id>/`, and it defines that directory as local working state, not an archive. Extracted records carry whatever PHI (protected health information) was in the source notes. For that reason the skill tells Claude not to copy the directory to shared drives or external systems without your explicit instruction, and to let you know that it can be deleted once you have what you need.